# Decision guide: will Claude Code start with a broken managed source?

A managed source is a file, MDM profile, registry value or similar channel that carries an organization's enforced Claude Code settings. Whether a fault in one blocks launch depends on the kind of fault.

**Is the source absent?** A missing file, profile or registry value is not a failure. Claude Code runs without it.

**Is the managed settings file empty?** It counts as `{}`, and startup continues.

**Is the malformed value in HKCU?** That user-writable registry key never blocks launch. You get a notice in `/status` and `claude doctor`.

**Is it present but not parseable as a JSON object?** Claude Code refuses to start and prints an error naming the source, even if another admin source delivers a valid policy. The triggers are:

- Managed settings file or drop-in file: invalid JSON, or a top level that isn't an object.
- MDM plist: macOS's `plutil` reports it malformed, or the converted content isn't a JSON object.
- HKLM: the `Settings` value isn't a string, is empty, or holds no JSON object.

**Does it exist but can't be read?** This covers a managed settings file, drop-in file, `managed-settings.d/` directory or MDM profile when no admin source supplies a policy. If the operating system denied the read, as with a root-only file, sessions start without that source's policies. `/status` and `claude doctor` record the failure, and `-p` runs also print it to stderr. Any other failure, such as an I/O error, makes every session exit at startup with a message to contact an administrator.

**Does a `policyHelper` compute the policy?** This executable's `managedSettings` output gets the usual per-entry repairs, but a schema violation that survives them fails the whole run. At startup Claude Code then refuses to start, as it does when the helper exits non-zero.